"It clones fine from my shell," Rafael tells his administrator. He is a backend developer who tuned git months ago with `git config --global`, yet the app on the same laptop can't load the company's plugin repository.

The two read different settings. When Claude Desktop on 3P clones a git plugin marketplace (a repository holding the `marketplace.json` catalog of plugins), the clone reads git's system-level configuration and skips anything set with `git config --global`. A setting that makes Rafael's terminal work can be invisible to that clone.

One step differs: if the marketplace entry sets `credentialKind` to `"userGit"`, which uses the user's own git credential helper, the separate credential lookup reads both levels.

The remedy is to put settings the clone needs, such as `http.sslBackend`, in the system-level file on each device, then click **Retry** in the banner on the **Plugins** page.